**Q: We have a small front-end app that should show up inside DataHub's sidebar. I'm new to this. Can the DataHub Skills plugin wire it in?**

If the app is a Micro Frontend, usually shortened to MFE, the DataHub Skills plugin in the Claude marketplace has a skill for it: `datahub-mfe-configure-app`. It configures a DataHub instance to load and display an MFE app. The plugin's listing says to use it for tasks such as registering an MFE with DataHub, adding an MFE to the nav sidebar, or setting up MFE config for local development. The sidebar entry is one of those named cases.